**Why does Claude Opus 4.6 have two cutoff dates, May 2025 and August 2025? Which one do I care about?**

They describe different things. August 2025 is the training data cutoff of Claude Opus 4.6. May 2025 is its reliable knowledge cutoff, meaning the date through which the model's knowledge is most extensive and reliable.

For deciding what you can count on Claude Opus 4.6 to know well, go by May 2025. A library version that shipped in July 2025, for example, falls before the training data cutoff but after the reliable one, so including its reference material in your prompt is the safer choice. If recency matters for your project, the current Opus model, Claude Opus 5.6, has a reliable knowledge cutoff of October 2026.